Sitting with a folder of PNG screenshots from bug reports, a QA engineer wants Claude on Google Cloud's Vertex AI to describe each one. He has written the message structure in Python but does not know what value to give the picture's `data` field: the file path, the raw bytes, or something else.

The `data` field of Claude's image block takes a base64 string, which is the file's bytes encoded as text. Python's `base64` module produces it:

```python
import base64

with open("image.png", "rb") as f:
    image_bytes = base64.standard_b64encode(f.read()).decode("utf-8")
```

The file is opened with `"rb"` to read it as binary. `base64.standard_b64encode` encodes the contents, and `.decode("utf-8")` turns the result into a string. That string goes into the block as `{"type": "image", "source": {"type": "base64", "media_type": "image/png", "data": image_bytes}}`. The 10MB per-image limit is measured on the encoded result.